**I've been telling my team that a 1M-token Claude context holds about 750,000 words. Still a fair estimate?**

Only for older models. About 750k words per 1M tokens describes Claude models that came before the current tokenizer, the component that splits text into tokens. Claude Opus 4.7 introduced the current tokenizer, and on it 1M tokens comes to roughly 555k words, or about 2.5M Unicode characters.

So the same token count holds fewer words than your rule of thumb suggests. A 700k-word collection would fit under the old estimate but exceed 1M tokens on the current tokenizer. Use 555k words when sizing input for models on the current tokenizer, and remember that both figures are approximations.